Bundle management in Claude Tag is divided between two places. A Bundle is a named set of access for Claude in Slack. In claude.ai, organization owners and Claude Tag admins can create a Bundle, and claude.ai is the only place where they can delete one. The Claude Tag API (beta, Claude Enterprise organizations only) attaches and detaches Bundles. It also changes parts of a Bundle, including its instructions for Claude, GitHub repositories, the plugins it loads, credentials for outside services, and allowed and blocked domains.